Stopwatch arithmetic with `Date.now()` surrounds the spot where a warehouse inventory console sends instructions to a Claude session. The developer would prefer a named step that owns the call. With OpenTelemetry and the Anthropic TypeScript SDK, that step is a span (a timed unit of work) made active around the SDK call, which makes it the call's parent.

```typescript
import { trace } from "@opentelemetry/api";

const tracer = trace.getTracer("my-service");

await tracer.startActiveSpan("summarize_issues", async (span) => {
  try {
    await client.beta.sessions.events.send(session.id, {
      events: [{ type: "user.message", content: [{ type: "text", text: "Summarize the open issues" }] }],
    });
  } finally {
    span.end();
  }
});
```

The tracer comes from `trace.getTracer`. The call, here a `user.message` event sent through the SDK's `beta` namespace, is awaited inside the async callback. Placing `span.end()` in `finally` closes the span even if the send throws.